`RevealAccountComplianceReviewCases` covers both `GET /v1/compliance/review/cases` and `GET /v1/compliance/review/cases/{id}` on Claude Platform on AWS. Two more IAM actions use the verb `Reveal` in place of `Get` or `List`: `RevealAccountComplianceReviewNotices` for `GET /v1/compliance/review/notices` and `RevealAccountComplianceReviewItem` for `GET /v1/compliance/review/items/{id}`. `RespondToAccountComplianceReviewCase` authorizes `POST /v1/compliance/review/cases/{id}/respond`, and `ListComplianceActivities` authorizes `GET /v1/compliance/activities`. All carry the `aws-external-anthropic` prefix and are CloudTrail Management events.